If an organization webhook endpoint on the Claude API (beta) is registered for restrictions and bans on user profiles and nothing arrives, that silence is expected. Anthropic lets you register the endpoint and build a handler from the published event format, but it hasn't made delivery live for these events. The two types affected are `user_profile.enforcement_action_opened` and `user_profile.enforcement_action_resolved`, and neither one is sent.